**The `instructions` string in the `webhook.ts` channel**

`instructions` is a field passed to the MCP `Server` constructor in `webhook.ts`, the TypeScript sample of a Claude Code channel (a server that pushes outside events into a session). Its text tells Claude two things: incoming messages appear inside a `<channel source="webhook" chat_id="...">` tag, and answers should go through the reply tool with the `chat_id` copied from that tag. Channels remain in research preview and must be explicitly enabled in Team and Enterprise organizations.

```ts
instructions:
  'Messages arrive as <channel source="webhook" chat_id="...">. ' +
  'Reply with the reply tool, passing the chat_id from the tag.',
```